**Mismatched library and `srt-win` builds on Windows**

A program that embeds its own `srt-win`, the Windows binary of Anthropic Sandbox Runtime, can end up running a build that differs from the library's. That matters because the library depends on the binary to write each session's read denies. In srt's alpha Windows support, a session therefore will not start if the binary fails to report the required capabilities, and the presence or absence of a recorded read grant on the user's profile makes no difference. The error raised is `srt_win_outdated`.